Unpushed work can be lost when a Claude Code self-hosted runner is replaced, because the replacement interrupts its sessions. An environment with runners already running goes through this twice, first ahead of issuing its first key and again at the switch to the egress rule, which restricts runner outbound traffic. In a brand-new self-hosted environment, the proxy comes first and the runners are started afterward. Both cases arise when adding the self-hosted Agent Proxy, a public beta feature.